The history screen that Yuki built for a property-management firm prints `[object Object]` where the model name belongs, and it crashes on two empty fields. The screen lists revisions of a Claude Managed Agents agent on Amazon Bedrock.

Both bugs come from the response shape of the beta List Agent Versions endpoint for Amazon Bedrock (`GET /anthropic/v1/agents/{agent_id}/versions`). In the example response, an item's `model` is an object with an `id` field rather than a plain string, and `archived_at` and `resource_arn` are both null:

```json
{
  "archived_at": null,
  "model": {
    "id": "us.anthropic.claude-sonnet-5-5"
  },
  "resource_arn": null
}
```

Yuki displays the `id` inside `model`, which here is `us.anthropic.claude-sonnet-5-5`. She also adds null checks before the screen formats `archived_at` or `resource_arn` for any item in the `data` array.